**When big tool outputs fill the context window**

Some agents on the Claude API accumulate bulky tool output, such as file reads, that they could retrieve again by repeating the call. For that workload, the first primitive to try is tool-result clearing, which removes older results from context but preserves the fact that the calls were made. During testing, look for the agent reading again what clearing has only just removed. The two settings to adjust are `keep` and `trigger`. This match between workload and feature comes from the Claude Cookbook as a starting point for experiments on your own agent.